**Q: In the Zoom Video SDK for Linux, I assume a participant's camera and their screen share come back as two different object types. Is that so?**

No, they share one type. The video-sdk skill of the partner-built Zoom plugin, in the anthropics/knowledge-work-plugins repository, shows both `user->GetVideoPipe()` and `user->GetSharePipe()` returning an `IZoomVideoSDKRawDataPipe*`. These objects are called user pipes. They sit at Level 4 of the SDK's singleton hierarchy, below the SDK singleton, the session and the users, and their purpose is to let you subscribe to raw video or raw share data from a specific user. The getter that you call on the `IZoomVideoSDKUser` decides which stream you get.

```cpp
IZoomVideoSDKRawDataPipe* videoPipe = user->GetVideoPipe();
IZoomVideoSDKRawDataPipe* sharePipe = user->GetSharePipe();
```